Live dashboards generated by Claude can be shared by users of one marketing plugin, according to that plugin's entry in the Claude marketplace. The same entry describes querying data, analyzing performance and managing ad campaigns across 200+ platforms, so dashboard sharing is one of several capabilities it claims. This plugin is listed under the name Supermetrics Marketing Analytics.